**Bundling code, documentation and templates with a skill**

When written instructions alone are not enough for an AI agent's task, an Agent Skill folder can carry supporting material. Executable code goes in `scripts/`. Documentation belongs in `references/`, while templates and other resources are placed in `assets/`. For a skill that uses all three, the directories are:

```
my-skill/scripts/
my-skill/references/
my-skill/assets/
```

None of the three is mandatory, since the Agent Skills format requires only `SKILL.md`, and authors can add other files or directories as well.